"Does it have to be that exact folder?" asks a developer at a sailing school, whose lesson-planning agent will run on a Mac with saved notes on each student. He would prefer a location of his own choosing.

It doesn't have to be. Memory stores in Claude Managed Agents (beta) need a writable `/mnt/memory` on a self-hosted worker's host, and on macOS `/mnt` is a symbolic link defined by a line in `/etc/synthetic.conf`. `/System/Volumes/Data/mnt` is one option for the link's target. Choosing another means changing the path in that line to match. The standard line is written by:

```bash
printf 'mnt\tSystem/Volumes/Data/mnt\n' | sudo tee -a /etc/synthetic.conf
```

The tradeoff is test coverage. `/System/Volumes/Data/mnt` is the only location Anthropic has tested, and it tested the setup on macOS 26.7.1 with the `ant` CLI worker.